**Automatic-upgrade hold on GKE: where self-hosted Claude Managed Agents uses it**

A hold on automatic upgrades keeps Google Kubernetes Engine (GKE) from upgrading a cluster on its own. Self-hosted Claude Managed Agents calls for one in two cases:

- **Release 0.16.0:** Remain on GKE 1.35 with the hold in place, because GKE can't return a cluster to an earlier minor version.
- **Latest release, new install, cluster older than 1.36.3-gke.1767000:** Set the hold, install, and then migrate the sandboxes while the hold is still active.